An `InputRequests` map, the Model Context Protocol (MCP) 2026-07-28 collection of server-initiated requests that a client must fulfill, can mix request kinds. The map below has an elicitation request (`elicitation/create`) asking for a GitHub username under `github_login`, and a sampling request (`sampling/createMessage`) limited to 100 tokens under `capital_of_france`:

```json
{
  "github_login": {
    "method": "elicitation/create",
    "params": {
      "mode": "form",
      "message": "Please provide your GitHub username",
      "requestedSchema": {
        "type": "object",
        "properties": {"name": {"type": "string"}},
        "required": ["name"]
      }
    }
  },
  "capital_of_france": {
    "method": "sampling/createMessage",
    "params": {
      "messages": [
        {"role": "user", "content": {"type": "text", "text": "What is the capital of France?"}}
      ],
      "maxTokens": 100
    }
  }
}
```